The Pricing page and the Cost Optimization page from Anthropic are required reading before any Claude API saving is sized. Per-model cost figures live on those pages and change with each model release, so the claude-api skill's cost guide restates few of them. Fetching the two pages is a mandatory step of the `cost-optimize` workflow, not background. Wherever a fetched page differs from a measured figure quoted in the skill's guide, the page wins.